The server-side `fallbacks` parameter of the Claude API names a model to take over when a request is refused. New code that calls Claude Fable 5.2 (`claude-fable-5-2`) should include it by default. It goes on the beta messages call, with `claude-opus-4-8` as the fallback model and the beta header `server-side-fallback-2026-07-01`. In the PHP SDK, the arguments are:

```php
fallbacks: [['model' => 'claude-opus-4-8']],
betas: ['server-side-fallback-2026-07-01'],
```